**Q: Okay, so I've sent Claude my question plus instructions for getting outside data. I'm curious what comes back first. Is it the finished answer already?**

In the tool use flow for Claude on Amazon Bedrock, the finished answer comes later. The second step is the tool request: Claude analyzes the question and asks your server for the specific external data it needs. Given a question about the weather, for instance, Claude recognizes that it needs current weather information and asks your server to get it. The code component that corresponds to this step is the ToolUse part, which your application has to handle. Once your server has fetched the data and sent it back, Claude produces its final response.